The request size limits of the Claude API can become the binding constraint when a request carries many images or large documents. Such a request might reach them before it reaches the token limit of the model's context window. Size is therefore something to check, together with price, ahead of sending a long request.